**Why hashing the whole feed event gives the wrong result**

The Activity Feed serves more keys on an Access Transparency event than the beta transparency log commits to. Canonicalizing the complete object would put those extra keys into the bytes and yield a hash for some other entry. To rebuild a leaf (one event's log entry) from Claude Compliance API data, keep only the fields defined by the leaf version and disregard the rest. The discarded keys include the integer that points to the leaf's own position, `transparency_log_leaf_index`, and the workspace identifier `workspace_uuid`. The field `workspace_id` is in the set and stays.